**Adding a wildcard over a repository that is read-only**

A Claude Tag Bundle holds `acme/docs` as read-only, and you want write access to all of `acme`. Sending `acme/*` in the write access list alone is refused, because the new entry covers a repository held in the other list. Keeping `acme/docs` in the read-only list of the same request fails too, as does listing it beside `acme/*`. Send both lists:

```json
{"repositories": ["acme/*"], "read_only_repositories": []}
```

That body goes to Update Bundle Repositories in the beta Claude Tag API, available only to Claude Enterprise organizations.